**Reference notes: the two artifact paths in the Compliance API**

Anthropic's Compliance API has an Apps section, rooted at `/v1/compliance/apps`, that spans chats, chat files, Claude-generated files, projects, project documents, artifacts, local and remote sessions, and Code Artifacts. Two entries in that list share a word and use separate paths: artifacts and Code Artifacts.

**Artifacts: `/v1/compliance/apps/artifacts`**

These endpoints work at the level of a version, with a single identifier, `artifact_version_id`.

```
GET /v1/compliance/apps/artifacts/{artifact_version_id}
GET /v1/compliance/apps/artifacts/{artifact_version_id}/content
```

The first line returns the version's metadata and omits the content body. The second downloads the version's content for compliance purposes.

**Code Artifacts: `/v1/compliance/apps/code/artifacts`**

```
GET /v1/compliance/apps/code/artifacts
GET /v1/compliance/apps/code/artifacts/{artifact_id}/versions/{version_id}
```

The first line is the List Code Artifacts endpoint, which lists Artifacts owned by organizations under the parent organization. The second is Download Code Artifact Version Content, which needs two identifiers, one for the Artifact and one for the version.

**Response behavior of the Code Artifact version download**

- *Streaming.* The content of the version is the response body itself. It arrives in chunks, and no `Content-Length` accompanies it.
- *Multiple files.* When `multi_file_format=zip` is set and the version has more than one file, the response is a ZIP archive of those files.
- *Exception.* The ZIP behavior excludes versions of a Claude Doc or a Claude Sheet, meaning an Artifact with an `artifact_type` of `claude_docs` or `claude_sheets`.